**The retry was rejected and the customer isn't connected**

Your exchange timed out, the resend returned `invalid_grant` because the first try had reached `auth.claude.com`, and a check shows no link for this customer. The single-use code is spent, so there is nothing further to exchange. In Linked billing, the Claude Platform OAuth beta feature, the way forward is to start over from the pushed authorization request, the request that comes before the customer's approval.